The founder of a bookkeeping startup shelved an idea some time ago for an assistant that would watch client accounts and act unprompted. Now he hears such assistants are being built again, and he asks his engineers what changed.

Anthropic's November 13, 2026 guide "Building always-on agents" described a resurgence over the preceding few months of always-on agents, meaning agents that manage context across sessions and act without direct supervision. It attributed the resurgence largely to recent model advancements that made them more practical to run, and gave two. First, it said the latest models have better judgment: they are more reliable at understanding user intent and knowing when to check in. Second, intelligence is becoming cheaper, with long-horizon tasks benefiting the most. Its example was a long-horizon coding benchmark on which Opus 5.5 cost 78% less per solved task than Opus 5.